An orchestra's librarian asks for a chat helper that can reach the sheet music tools on the ensemble's MCP server, a remote service offering tools. The Go developer has defined the server but cannot tell which struct field picks it, which sets the baseline, and which adjusts a single tool.

In the Go SDK for the Claude API, the beta MCP connector keeps all three in `anthropic.BetaMCPToolsetParam`. It enters `Tools` through the `OfMCPToolset` variant of `anthropic.BetaToolUnionParam`.

- `MCPServerName` selects the server, using the name given in `MCPServers`.
- `DefaultConfig`, of type `anthropic.BetaMCPToolDefaultConfigParam`, holds the default tool setting.
- `Configs`, of type `map[string]anthropic.BetaMCPToolConfigParam`, holds settings for individual tools, with tool names as keys.

```go
{OfMCPToolset: &anthropic.BetaMCPToolsetParam{
    MCPServerName: "my-server",
    DefaultConfig: anthropic.BetaMCPToolDefaultConfigParam{Enabled: anthropic.Bool(false)},
    Configs:       map[string]anthropic.BetaMCPToolConfigParam{"find_score": {Enabled: anthropic.Bool(true)}},
}},
```

The request goes through `client.Beta.Messages.New` with `anthropic.AnthropicBetaMCPClient2025_11_20` in `Betas`.